**Reference table: what a request needs before you see a given result**

Several behaviors of the Claude Messages API appear only when the request, the model or the SDK call meets a condition. Resumable Messages, named in two rows, is a beta feature under which one turn can span several requests.

| Result | Condition |
| --- | --- |
| `stop_reason: "model_context_window_exceeded"` (the context window filled up) | Claude 4.5 and later models can return it with no header. An earlier model needs the beta header `model-context-window-exceeded-2025-08-26`. |
| `stop_reason: "server_timeout"` (the API ended the request at or before its server timeout) | The request enables Resumable Messages. No other request gets this value. |
| A `stop_details` value that isn't `null` | Either the stop reason is `refusal`, or the request enables Resumable Messages. In the second case every response has the object, and its `type` repeats `stop_reason`. |
| `max_tokens` above about 21k in the Anthropic Python SDK | The call streams. |
| `stop_reason: "pause_turn"` | The server-side loop that runs server tools hit its iteration limit. A call to a tool that your code runs gives `tool_use`, never this value. |

*On the timeout row.* Read `stop_details.resumption.type`. Any value other than `available` belongs to the Resumable Messages troubleshooting case "The response has no token".

*On the streaming row.* A non-streaming call that wants long output stays under the threshold and checks whether the window filled first:

```python
response = client.beta.messages.create(
    model="claude-opus-5-6",
    max_tokens=20000,
    messages=[{"role": "user", "content": long_input}],
)
window_full = response.stop_reason == "model_context_window_exceeded"
```

*On the `stop_details` row.* Code that detects refusals by testing `stop_details` for `null` misfires once Resumable Messages is on, so test `stop_reason` instead.